Leaving threads for a while is the required move when a Claude API message thread compacts during an unfinished async tool call. Under threshold compaction (beta), you detect this by scanning all messages you sent, including those in the request that reached the trigger, for a call whose newest result is marked `status: "running"`. Requests then omit `thread` and carry the whole conversation: earlier messages first, the summary block after them, and the `compact_20260112` edit as before. The detour ends at a later `compaction` block with a summary and no running call, which can seed the new thread.